ransomware-remediation is a skill in the Eon plugin for Claude with two jobs. First, it investigates ransomware, malware, and data-anomaly findings on Eon-protected resources. Second, it builds a remediation playbook to restore the affected resources to their last verified-clean recovery point. It is one of five skills in the plugin, which the Claude marketplace lists as the Eon MCP server.